**Torn between P2 and P3. Which one?**

Choose P2 if you are following the ticket-triage skill in Anthropic's customer-support plugin. The skill ranks support tickets from P1 (Critical) to P4 (Low), and its best practices say to err on the side of higher priority when in doubt. The stated reason is that "it's easier to de-escalate than to recover from a missed SLA". An SLA, or service-level agreement, sets the expected response time, and the skill's expectations differ by level: a response within 4 hours for P2 (High) and within 1 business day for P3 (Medium). A ticket rated too high can be lowered later, while one rated too low may get its reply after the deadline that should have applied.